A moving company's deploy job checks its quoting plugin's scan once per second and crashes whenever the scan field comes back empty. The developer wants a saner waiting loop.

The Plugins API for Claude Enterprise runs content scans in the background, and the result is read from the version itself:

```
GET /v1/organizations/plugins/{plugin_id}/versions/{version}
```

The loop needs three rules. If `content_scan` is `null`, the version was not scanned, so there is nothing to check and no reason to wait. Otherwise, read the version again every 30 seconds until `content_scan.status` is no longer `processing`. Finally, stop at a limit of your own, such as 15 minutes, because the API sets no time limit on a scan.

Most scans complete in about 1–2 minutes, so a typical run makes only a handful of requests before the job acts on the result.